Getting a string from a Claude Messages API response in Python should work even when the response has no text block at all. One expression covers both situations: it yields the text of the first text block if there is one, and an empty string otherwise. It returns that single block's text and ignores any later text blocks. The expression uses Python's built-in `next` over `response.content` with `""` as the default:

```python
def first_text(response):
    return next(
        (block.text for block in response.content if block.type == "text"),
        "",
    )
```